Detailed metrics sometimes come in an Excel file, which some companies publish under a name such as "Supplemental Financial Information" or "Investor Data Sheet". The slides that management showed on the earnings call are often posted as a PDF investor presentation next to the press release on the company's investor relations site. Both items are to be collected only if available. Together they make up the supplemental materials in the workflow that Anthropic's earnings-analysis skill (earnings-reviewer plugin, financial-services GitHub repository) gives Claude.